**One-sided transactions and manually priced legs in TRES swap repricing**

A complete swap needs both an outflow (asset surrendered) and an inflow (asset received), so a transaction with legs on only one side is skipped. A subtransaction marked `isManualFiatValue == true` was already manually repriced and is brought to the user's attention for review. These two edge-case rules govern how the tres-asc845-swap-reprice-skill of the TRES Finance plugin for Claude Code handles such records during ASC 845 repricing.